**Q: Some of the MCP servers I use speak the 2026-07-28 protocol and some are still on 2025-11-25. Can one Rust client negotiate with both?**

Yes, with the `Auto` lifecycle mode of `rmcp`, the Rust SDK for the Model Context Protocol (MCP). The Rust client in MCP's client tutorial connects like this, where `config` is its `ClientConfig` and `process` is the server's `TokioChildProcess`:

```rust
let session = config
    .serve_with_lifecycle(
        process,
        ClientLifecycleMode::Auto {
            preferred_versions: vec![ProtocolVersion::V_2026_07_28],
            legacy_version: Some(ProtocolVersion::V_2025_11_25),
        },
    )
    .await?;
```

`Auto` first probes `server/discover` for the preferred `2026-07-28` revision. It falls back to the `2025-11-25` `initialize` handshake named in `legacy_version`. The tutorial's Python and TypeScript clients negotiate in the same manner.